Anthropic's initiating-coverage report template, in the financial-services repository, has chart guidelines covering density and placement as well as appearance. Charts should have high information density, using their space efficiently, and the report should mix chart types for visual interest. Annotations highlight key insights, and sparklines (small inline trend charts) go in tables where appropriate. Charts are embedded in the text and never placed on standalone pages.